# Self-test: true or false on cutting Claude costs with an eval

Setting: a grid of Claude model tiers (rows) by effort levels (columns), a quality floor, and an incumbent, meaning the current passing cell with cost c*.

**1. A single run that scores just under the baseline mean shows parity.**
False. That score is as likely below baseline as at it. One measured migration set its floor above the mean for this reason.

**2. Dropping the higher-effort cells of a row after a pass assumes that more effort means more quality.**
False. Those cells cost more than the pass and cannot beat it, whatever they would score.

**3. Skipping lower tiers at an effort where a higher tier failed does rest on an assumption.**
True. It presumes quality is monotone across tiers.

**4. With an incumbent set, a failing tier should be pushed through every effort level.**
False. The limit is one or two notches, because quality is only weakly monotone in effort.

**5. A false fail does more harm than a false pass.**
False. A false fail shifts the walk one cell right. A false pass sets c*, prunes the real winner, and surfaces at the final confirm after those cells are gone.

**6. A fail on the tier below validates the pass above it.**
False. It carries no information about that pass.

**7. Cost projections err in only one direction.**
False. One measured projection from an incumbent's higher-effort token profile was 2.8× too high, and effort matching reversed its verdict to cheaper than the incumbent. Another program's early projections were about 2× optimistic, which prunes too little.